**Q: If I type a parameter as `date` in an MCP Python SDK tool, what does Claude actually see? Same question for `int` and for `read_only_hint`.**

The SDK (version 2) converts them when it builds the tool definition, the JSON that Claude receives in place of your code. For a `find_available_rooms` tool with `day: date` and `hour: int`, the input schema's properties include:

```json
{
  "day": {"type": "string", "format": "date"},
  "hour": {"type": "integer"}
}
```

So a Python `date` appears as a string with the format `date`, and an `int` appears as `integer`. The annotation changes spelling on the way: `ToolAnnotations(read_only_hint=True)` in the `@mcp.tool()` decorator becomes `"annotations": {"readOnlyHint": true}` in the definition.